Lena, a site reliability engineer at a streaming startup, wrote error handling for the step that makes her company's bucket available to the Claude API. Her code assumes that every named failure is a 400, and a test run that returns 403 slips past it. The step uses Activate External Storage, the beta method `POST /v1/organizations/external_storage/{external_storage_id}/activate` for a pending bucket in the organization's own cloud account.

Two of the method's error codes have other statuses. `sandbox_egress_restricted` comes with HTTP status 403, and `authorization_check_unavailable` comes with HTTP status 503. Both appear in the response body under `error.details.error_code`. Lena should read that field on 403 and 503 replies as well, and keep a default case, since the Claude API's general HTTP errors are also possible.